Before each restart, Tomás, an infrastructure engineer at a logistics firm, wants an old runner to turn away newcomers while its current users finish. He worries that a runner told to stop will look dead and lose its sessions to another machine.

Claude Code self-hosted environments (public beta, Team and Enterprise plans) handle this with the runner flag `--defer-shutdown-max-min <n>`, available from Claude Code v2.1.238. With the flag set, the first `SIGTERM` or `SIGINT` makes the runner stop taking new work, while it goes on serving the sessions it already holds for up to `n` minutes. The runner also keeps polling during that time, so the control plane doesn't requeue those sessions to another runner.

Tomás sets the flag and sends a single signal when he starts a restart. He avoids sending another, because a second signal at that point starts the drain, the runner's graceful shutdown, immediately.